**Q: I'm new to the Anthropic TypeScript SDK. When I catch an API failure, what can I read off the error object, and what happens if the response left something out?**

An API failure in `@anthropic-ai/sdk` is an `APIError` or a subclass. `APIError` has members for the properties that every error body shares, and a member is `null` when the body lacks that property.

Where the API spec declares error codes, `APIError` has two more members, `errorCode` and `details`. The SDK also has a class for each specific code, and that class narrows those two members. Expect `null` on the shared members when a body is incomplete, and match on a code's class when you want the narrower `errorCode` and `details`.